Between the prompt being edited and the number being reported, a Claude-powered app may have a random generation step. For instance, the prompt synthesizes a corpus and the eval grades reads against that corpus; memory stores and retrieval indexes follow the same pattern. Ahead of the first round of iteration, such a flow needs its baseline artifact regenerated two or three times from the untouched prompt, with identical scoring for each result. What this procedure exposes is build variance, a concern whenever the scored artifact is produced from the tuned one.